**Auto-approving file edits while tracking todos**

A prompt such as "Create a static website with a home page, an about page, and a shared stylesheet, and track progress with todos" has Claude change real project files. To have the Claude Agent SDK approve those edits automatically, set the session's permission mode to `acceptEdits`. Python spells the option `permission_mode`, and TypeScript spells it `permissionMode`. Other permission modes exist as alternatives.

```python
options = ClaudeAgentOptions(
    max_turns=15,
    permission_mode="acceptEdits",
    env={"CLAUDE_CODE_ENABLE_TODO_TOOLS": "1"},
)
```